To negate a test in a Claude Approvals policy file, rewrite the condition with the opposite operator. Conditions don't have a NOT to put in front of a test. Claude Approvals, the GitHub check that shows whose approval a pull request still needs, points to this fix with a refusal whose opening words are "a condition has no NOT". While that message stands, none of the policy file can be used, so the condition has to be rewritten.